**I'm a DBA. I understand the SAP HANA CLI plugin for Claude Code has security tooling, including who holds which privileges. Is that right?**

That is correct. Security is one of the eight capability categories in the SAP HANA CLI plugin, and it has three parts: user and role management, privilege analysis, and audit logs. Privilege analysis is the piece that addresses who holds what, while user and role management deals with the accounts and roles themselves. The plugin's marketplace listing gives a matching example request you can make to Claude once your SAP HANA connection is configured: "List all user privileges and run a security audit".